An Etsy seller who has a product photo and a handful of facts can have them turned into a draft listing to look over. The draft carries a category, a description, 13 tags and a title. The Claude marketplace plugin that does this job is called Create Listing for Etsy.